**Q: How do I deny all tools on a managed MCP server in Claude Desktop by default and allow just a few? Do wildcards work?**

Wildcards work: a tool name in the `toolPolicy` of a `managedMcpServers` entry can use `*`, like `read_*`. To block by default, set `"*": "blocked"` and add exact `allow` names (the two below are examples):

```json
"toolPolicy": {
  "*": "blocked",
  "read_page": "allow",
  "search_pages": "allow"
}
```

In third-party mode, an exact name takes priority on servers the app connects to. The exception is a `blocked` name like `delete_*`, which an exact name does not override. Otherwise the strictest policy applies, so use exact names for the tools you allow instead of a pattern such as `read_*`.